**Can I count on `content_scan.reason` being filled in whenever a plugin is flagged? I want to print it in alerts.**

Plan for it to be empty sometimes. In the Claude Enterprise Plugins API, `reason` depends on the scan's state. With an `assessment` of `warn` or `fail`, it names the main concern, such as `guardrail_tampering`, but it is `null` if the scan reported none. With a `status` of `errored`, it explains why no `assessment` exists. In all other cases it is `null`.

Spelling varies by request as well. One that sends the `ce-plugins-2026-09-01` beta receives the `warn` and `fail` values with hyphens instead of underscores, for example `guardrail-tampering`. Trigger alerts on `status` and `assessment`, and show `reason` as optional detail.